**`cleanupPeriodDays` keeps applying after unified Claude is on**

`cleanupPeriodDays` is a Claude Code setting that Claude Desktop reads to decide how long an inactive Cowork (local mode) task stays on a computer under the HIPAA configuration. The default is 30 days. Turning on unified Claude doesn't pause this cleanup: Claude Desktop still permanently deletes local tasks that stay inactive for longer than that period. Before an Owner turns on unified Claude, ask members to copy any work they need out of their task folders to a location the organization's records policy allows.